# Decision guide: cloud or your own computer for a Claude task

Start by looking at the message box in Claude. If it has no separate **Chat** and **Cowork** options, the two are combined. If it shows both options, you have the legacy experience.

| Your situation | What to use |
| - | - |
| Combined experience, and you want to follow the task from several devices | Describe the task in a conversation. It runs in the cloud on every device. |
| Combined experience, and a new task should run only on your computer | Use Claude Code in the Claude Desktop app. |
| A Cowork task already exists and you want it in Claude Code | Move it with **Download task data** and `/port-task-data`. |
| Team or Enterprise plan with separate **Chat** and **Cowork** options | Sessions can run in the cloud or on a member's computer. |

**On Pro, Max, or Ultra, don't search for a location switch.** These plans offer no setting for choosing where a task runs. Opening Claude Desktop and starting the task in a conversation there doesn't make it local, because conversation tasks run in the cloud from desktop too. The choice is between products: a conversation for cloud work, Claude Code in the desktop app for work confined to your machine.

**Changing course doesn't mean starting over.** Open the Cowork task, choose **Download task data**, and unzip the result. Then open that folder in Claude Code and run `/port-task-data`, which resumes the work with your context.

**The legacy row is narrow.** It covers Team and Enterprise plans only while their message box keeps **Chat** and **Cowork** apart.